# How to enable WSL sessions in Claude Code Desktop on managed Windows devices

Claude Code Desktop on Windows can run a Code session inside a WSL 2 distribution. On a device that Claude Desktop detects as organization-managed, these sessions are off by default. The presence of `C:\Program Files\ClaudeCode\managed-settings.json` is one example of what triggers that detection. The registry policy that turns them on requires Claude Desktop v1.19367.0 or later.

1. **Deploy the registry value.** Writing to HKLM takes administrator privileges, and the same value under HKCU doesn't enable WSL sessions.

   ```text
   Key:   HKLM\SOFTWARE\Policies\Claude
   Name:  disableWslSessions
   Value: REG_SZ string false, or REG_DWORD 0
   ```

   This is the Claude Desktop policy key. The `ClaudeCode` key, which carries managed settings, is a separate key.

2. **Keep the managed settings file.** If you deploy `C:\Program Files\ClaudeCode\managed-settings.json`, leave it where it is. Desktop allows WSL sessions alongside that file once `disableWslSessions` is `false` under HKLM.

3. **Start a WSL session.** Desktop reads the policy at the start of every WSL session, so the app needs no restart.

4. **Extend your policy into the distribution.** Managed settings are the organization policy that takes precedence over developer configuration. The session's Claude Code process runs inside Linux and resolves them through the WSL discovery path, by default `/etc/claude-code`, so Windows-only sources don't reach it. Deploy `wslInheritsWindowsSettings: true` through the HKLM registry or the `C:\Program Files\ClaudeCode` file, and WSL sessions inherit the policy that host sessions follow.

5. **Verify.** Open the Claude Code CLI inside the WSL distribution, run `/status`, and read the `Setting sources` line.